**Tuning a slow token script**

Hana's bank issues short-lived search tokens through a script that typically takes about 70 seconds to finish. She uses it as the `headersHelper`, the script that prints auth headers, in a `managedMcpServers` entry for Claude Desktop on 3P (third-party). She wants it to run less often and to finish before the cached headers run out.

Two integer fields control the timing. `headersHelperTtlSec` sets how many seconds the helper's headers are reused before it runs again, and defaults to 300. `headersHelperRefreshBufferSec` makes the helper re-run mid-session that many seconds before the TTL expires, and defaults to 60. The buffer should be larger than the helper's typical runtime, so the default is too small for Hana's script.

```json
{
  "name": "web-search",
  "server": "websearch",
  "provider": "tavily",
  "headersHelper": "/opt/bank/token.sh",
  "headersHelperTtlSec": 900,
  "headersHelperRefreshBufferSec": 120
}
```